**Creating, inspecting, renaming and deleting a team in Zoom Revenue Accelerator**

A team in the Zoom Revenue Accelerator API can be created, looked up, given a new name and deleted. The Zoom plugin's endpoint inventory in anthropics/knowledge-work-plugins maps those four tasks, in order, to these requests and operation IDs:

```
POST   /zra/team            CreateTeam
GET    /zra/team/{teamId}   GetTeamDetail
PATCH  /zra/team/{teamId}   UpdateTeam
DELETE /zra/team/{teamId}   DeleteTeam
```

Only creation goes without a `{teamId}` in the path. The rename operation, summarized as "Update Team name", is the one called `UpdateTeam`.